**`input.text` means something different in each computer tool**

`input.text` appears in three tool methods of a Python driver for Claude's beta computer toolset. For `type`, it is the text to enter. For `key`, it is what to press, `input.repeat or 1` times. For `left_click`, it is a modifier held during the click, such as `"shift"`. `left_click` also gets `input.coordinate`, either `[x, y]` or `None` for the cursor's position, and returns `None`; Claude then reads "Clicked."

```python
# self.display is your own desktop wrapper
def key(self, context: BetaToolsetCallContext, input: BetaComputerKeyInput) -> None:
    self.display.press(input.text, input.repeat or 1)
```